An operations analyst notices that AI answers about her long shipping logs occasionally skip entries from the center of the file. She treats it as a random glitch and simply resends the same prompt, hoping for a luckier result.

The tendency she is seeing in large language models is structural rather than a quirk. In transformer models, attention patterns naturally weight the edges of the context window more heavily, the context window being the full stretch of text the model is working from. Information sitting in the middle of a long context is therefore more likely to be missed. Resending identical text leaves those entries in the same weak position. When she prompts Claude, the better move is to restructure: trim the log to what the question needs and place her most important instructions at the beginning and end of the context.